`allowManagedHooksOnly` and `disableAllHooks` on a device, and `disableSideloadFlags` on an SSH host, are Claude Code managed settings keys whose changes apply only to Claude Desktop remote sessions that start afterward. A session that is already running is not updated. Turning off or removing a plugin on the device works similarly: new sessions start without it, while running sessions can keep its hooks. To stop the hooks of a running session, end its Claude Code engine on the host.